`user_actor` and `system_actor` are actor types on Anthropic Compliance API Security posture activities, and each has its own fields in the Open Cybersecurity Schema Framework (OCSF) 1.6.0 mapping. Every row below applies only to the actor type it names.

| Actor type | Activity field | OCSF attribute |
| --- | --- | --- |
| `user_actor` | `actor.user_id` | `actor.user.uid` |
| `user_actor` | `actor.email_address` | `actor.user.email_addr` |
| `user_actor` | `actor.ip_address` | `src_endpoint.ip` |
| `user_actor` | `actor.user_agent` | `http_request.user_agent` |
| `system_actor` | `actor.service` | `actor.app_name` |